**Can a different MCP server replace a pre-configured one?**

Any MCP server in a given category works with Anthropic's Data Analyst plugin, even when it is not among the specific servers pre-configured in the plugin's `.mcp.json` file. The reason lies in how workflows are written. They refer to categories of tool, including data warehouse, notebook and product analytics, instead of naming particular products. The plugin's `CONNECTORS.md`, found in the GitHub repository anthropics/knowledge-work-plugins, calls this property "tool-agnostic" and states it of plugins generally.